**Questions about work poller settings after a webhook fires**

These answers cover the work poller, the SDK helper that claims items from the queue of a Claude Managed Agents self-hosted environment, when a `session.status_run_started` webhook triggers it in place of an always-on worker.

*What makes the poller finish?* In Python, `drain=True` makes it stop once the queue is empty.

*Does it wait for new items to arrive?* It does not block when `block_ms=None`, which selects non-blocking polling.

*Why is `auto_stop` turned off?* Each claimed item goes to `handle_item`, which force-stops the item itself. The poller has no stop to send, so it takes `auto_stop=False`.

*How are those settings written in TypeScript?* The names are camelCase and the non-blocking value is `null`:

```typescript
client.beta.environments.work.poller({
  environmentId,
  environmentKey,
  blockMs: null,
  reclaimOlderThanMs: 2000,
  drain: true,
  autoStop: false
})
```

The delivery is first verified with `client.beta.webhooks.unwrap(body, {headers})`, and each item is serviced with `client.beta.environments.work.worker({workdir}).handleItem({workId, environmentId, sessionId, environmentKey, workSecret: work.secret})`.

*And in Go?* `Drain` is a plain boolean, while the other three settings use `param` helpers. The poller runs in a goroutine off `context.Background()`.

```go
environments.NewWorkPoller(ctx, client, environments.WorkPollerOptions{
	EnvironmentID:      environmentID,
	EnvironmentKey:     environmentKey,
	BlockMs:            param.Null[int64](),
	ReclaimOlderThanMs: param.NewOpt[int64](2000),
	Drain:              true,
	AutoStop:           param.NewOpt(false),
})
```

*What is the value 2000 for?* It is the reclaim setting in milliseconds, which re-claims items that were leased to a dead worker.

*Should the loop filter out items that are not sessions?* It has no need to. `handle_item` skips non-session work items, so the loop passes along everything that the poller yields with no `work.data.type` check.